**Checking a new collector without waiting for traffic**

Priya, a platform engineer at a logistics firm, has just registered her team's trace collector with her Anthropic organization. She wants to know right now whether Anthropic can reach it, and she would rather not sit refreshing a dashboard until something shows up.

The Claude API has an endpoint for this job: Test a Telemetry Destination. It sends one test span to the destination and reports how the destination answered. The call is a POST with the destination's ID in the path:

```
POST /v1/organizations/telemetry_destinations/{destination_id}/test
```

The response carries a `result` object. Its `type` is `success` when the destination answered with a 2xx status, or `failure` with the reason in `error`. Priya gets an answer about delivery from a single request.